**Q: An MCP extension that's reached Stable has been reviewed a lot. Can I trust the extension data that the other side sends me?**

You should not. SEP-3392, the Model Context Protocol's Extension Lifecycle process (created 2026-09-25), says implementers of extensions at all stages SHOULD treat extension data received from a peer as untrusted. SEP-2133, the earlier proposal that defined MCP extensions, requires this, and SEP-3392 keeps it.

The stages (Experimental, Beta and Stable) decide which protocol changes are allowed, who approves them and what stability implementers can expect. The guidance on peer data does not relax as an extension matures. It covers both directions: a client receiving extension data from a server, and a server receiving it from a client.